**Q: I've done a fair bit of iOS work, and I'm guessing Zoom delivers AI Companion changes through a delegate, the meeting service delegate specifically. Am I right?**

You are. In the Zoom Meeting SDK for iOS, a class implementing `MobileRTCMeetingServiceDelegate` receives the AI Companion events, according to the AI Companion reference in the partner-built Zoom plugin for Claude (Anthropic's knowledge-work-plugins repository). Implement `onAICompanionActiveChanged(_ isActive: Bool)` to learn when AI Companion's active state changes, and `onAICompanionFeaturesChanged()` as the place to refresh the list of available features.

```swift
class MeetingDelegate: NSObject, MobileRTCMeetingServiceDelegate {
    func onAICompanionActiveChanged(_ isActive: Bool) {
        print("AI Companion active: \(isActive)")
    }

    func onAICompanionFeaturesChanged() {
        // Refresh available features
    }
}
```